**The with-skill and without-skill pattern**

The core pattern of Agent Skills evals (structured evaluations of a skill's output) is a pair of runs for every test case. One run happens with the skill. The other happens without it, or with a previous version of the skill. That second run serves as the baseline, the reference point against which the skill's results are compared. A set of three test cases therefore produces six runs.